**Five misconceptions about reducing Claude API latency**

**"Typing `/claude-api latency-optimize` rewrites my code."** With nothing after it, the subcommand reads the code that calls the Claude API and any timing logs, works out where the time goes, and describes two or three fitting changes, each with its risks and what measuring it would take. It makes none of them. A request such as "make it faster" is what has it make the changes, and even then a change that costs money is only proposed, with its price, until a chosen cost limit covers it.

**"Any analysis will run up my bill."** Reading code and existing logs is unbilled. Timing a change is billed, because it makes real Claude API calls. When no budget has been named, the unbilled analysis can be completed and the paid measurement waits as one step for approval.

**"Without an eval, nothing can start."** An eval, which tests whether answer quality held, is required before a change is called a win. The latency profile, the list of options and proposed diffs need none. `/claude-api build-eval` creates one for a project that lacks it.

**"Some changes are too harmless to check."** Options do differ in how likely they are to alter the answers. In a project with no eval, the least likely ones are listed first and those most in need of a quality check are marked. None is safe unchecked.

**"Faster output means paying for fast mode."** Fast mode does cut the wait, at extra cost. It acts on the part of task time given by output tokens ÷ output speed, and producing fewer output tokens shrinks that same part without adding cost. Weigh any paid lever's cost against its gain, and consider the no-added-cost changes on the same term.